**Is this a bug? Budget is `"1000"` ($10.00), the reported `list_cost` shows exactly the cap, and my Claude Managed Agents session is still working.**

That is expected. The reported `list_cost`, the session's consumption priced at public list rates, is rounded to the nearest cent, whereas budget enforcement compares exact amounts. Rounding can shift the reported number by up to half a cent in either direction. An exact cost of $9.997 is reported as $10.00 but is still under your cap, so the session may not be paused yet.

Don't infer the pause from that figure. The dependable signals that the cap was reached are `stop_reason: budget_reached` on the idle session, or the 400 returned when you send a `user.message`.